**Letting Claude run rootless Podman while Bash sandboxing is on**

Rootless Podman creates user namespaces, so on Linux and WSL2 it can fail when Claude Code runs it in the Bash sandbox, reporting `cannot clone: Operation not permitted`. The way forward is to take the required Podman commands out of the sandbox and leave the rest in. A pattern such as `podman build *` does that for builds. Because an exempted command can use your own access to files and hosts, avoid broad patterns. The setting that holds these patterns is the `sandbox.excludedCommands` list.